Claude Sonnet 4 stopped being available on the Claude API on June 15, 2026. Its deprecation was announced on April 14, 2026, in a notice that also covered Claude Opus 4. An application that still sends `claude-sonnet-4-20250514` to the Messages API gets a 404 `not_found_error`, the response for a retired model. The fix Anthropic recommends is to change the model ID to `claude-sonnet-5-5`.